**The operator sent a tenant ID along with one agent's ID. Where do I put it?**

*I'm linking Keycloak users for our self-hosted Claude Managed Agents deployment, and the other agents came without one.*

It goes inside the **User ID** of that user's identity provider link. That value is the grant's `sub`: take the deployment's issuer URL, swap `https` for `wimse`, then append `/issuers/default/agent/` and the agent ID. A tenant ID from the operator takes the place of `default`.

With an issuer URL of `https://agents.example.com`:

```text
No tenant ID:   wimse://agents.example.com/issuers/default/agent/<agent ID>
With tenant ID: wimse://agents.example.com/issuers/<tenant ID>/agent/<agent ID>
```

Agents that came without a tenant ID keep `default`. **Username** on the link stays the plain agent ID either way.